**Unified Claude**

Unified Claude is the Claude Desktop experience that combines Chat and Cowork. Current versions of Claude Desktop have it on by default, even when an admin turned Cowork off earlier. Switching it off removes both Chat and Cowork, while Code isn't affected. If earlier settings leave only Code on, the newest versions keep that arrangement until December 17, 2026. Admins moving an organization from Claude Enterprise to Claude Desktop on a third-party cloud provider should base their screenshots and training material on the Unified Claude layout.